Undoing an individual spend limit in Claude Enterprise means removing the member's override, after which any default inherited from the seat tier, group, or organization applies again. The Spend Limits API identifies the override by its spend limit ID, which starts with `spl_`, and it returns that `id` in the response. With an Enterprise Admin API key that has `write:spend_limits`, the request is `DELETE /v1/organizations/spend_limits/{spend_limit_id}`. The Python beta equivalent is `client.beta.organization.spend_limits.delete("spl_01RsTuVwXyZaBcDeFgHiJk")`. Only per-user rows can be deleted this way.